**Which `type` enums survive the upgrade to Claude API version 2026-10-21**

Whether a single-member enum still exists after the upgrade depends on whether its field is required. A required field with just one possible value has become a constant in the Claude SDKs for C#, Go, Java, PHP, and Ruby, and its enum type is deleted. This mostly touches `type` on the beta Managed Agents classes, and the JSON on the wire does not change. An optional `type` is left with its enum. That group includes `Anthropic::Beta::BetaManagedAgentsGlobToolConfigParams` in Ruby, `BetaManagedAgentsBashToolConfigParams` in Java, and `Anthropic\Beta\Environments\BetaPackages` in PHP.